Cliff Hall, Ola Hungerford and Bob Dickinson are the three WG Leads of the Model Context Protocol (MCP) Inspector V2 Working Group. Cliff Hall is with Futurescale, Ola Hungerford with Nordstrom and Bob Dickinson with TeamSpark.ai. Each lead has an ongoing term and holds Maintainer level in the group. Tobin South of Anthropic belongs to the group at Member level.